Every Monday, the e-commerce manager of a tea company is asked the same thing: how did last week go, after returns, and was it better or worse than before?

A command in the Windsor.ai for Finance plugin for Claude matches that routine:

```
/revenue-report
```

It reports weekly gross revenue, refunds and net revenue, and it sets them against the previous period. The three figures cover what came in, what was refunded and the net result, while the comparison answers the better-or-worse question.

`/revenue-report` can draw on Stripe, PayPal, Braintree, Chargebee, QuickBooks or Xero, which are all six of the services the plugin covers. The tea company takes its orders through Braintree, so the manager can run the command on that data.